**Why does my Claude stream pause during tool calls?**

*So here's a funny one: text streams smoothly from the Messages API, but as soon as Claude begins a tool call, events stop for a bit and then several show up together. I expected the arguments to trickle in just like text. Is my connection stalling?*

Pauses like that fit the default behavior. For a streamed `tool_use` block, the Claude API holds each key and value of `input` until the pair is complete. While the model is generating a value, there might be a gap between events. Once the full key and value are ready, the API releases them as several `content_block_delta` events containing chunked partial JSON. If you need parameter values sooner, tool use supports fine-grained streaming, enabled per tool with `eager_input_streaming`.